**Looking up a user or a team in Zoom Scheduler**

Getting a user from the Zoom Scheduler API takes a GET request to `/scheduler/users/{userId}`, the only operation in the users tag, with operation ID `get_user`. The team listing is a GET request to `/scheduler/teams`, using the plural in the path. In the partner-built Zoom plugin's inventory it is the sole entry under the team tag, and its operation ID is `Listteam`.